Since her team switched on its new LLM gateway (a proxy between Claude Code and the model provider), Aisha's prompts return `400` errors mentioning `context_management` or `Extra inputs are not permitted`. The gateway forwards requests to an upstream that rejects fields Claude Code sends to Anthropic-format endpoints. Her first step is a variable that suppresses most pre-release fields:

```bash
export CLAUDE_CODE_DISABLE_EXPERIMENTAL_BETAS=1
```

The flag doesn't gate every beta. If an unrecognized field still triggers the error, she sets the `CLAUDE_CODE_USE_*` provider variable that matches the upstream, such as `CLAUDE_CODE_USE_BEDROCK` for Amazon Bedrock, so that Claude Code sends only what that provider accepts. Further steps depend on which field the message names.